**Q: I assumed the custom filtering file for Anthropic's Claude Code Security Reviewer Action would be YAML or JSON, like most CI config. Is that right?**

No, the file should be plain text. The file that you pass through the action's `false-positive-filtering-instructions` input should contain three main sections:

1. **HARD EXCLUSIONS** lists patterns that should be automatically excluded from findings.
2. **SIGNAL QUALITY CRITERIA** holds questions for assessing whether a finding represents a real vulnerability.
3. **PRECEDENTS** gives specific guidance for common security patterns in your environment.

Together these sections let the action filter out false positives, the reported issues that are not real vulnerabilities, according to your own criteria. The workflow that references the file is YAML, but the instructions themselves are ordinary text.